**How to get an organization-level login for the Anthropic Terraform provider**

Organization resources, such as `anthropic_workspace` or `anthropic_service_account`, require an organization-level credential when the Anthropic Terraform provider (`anthropics/anthropic`, beta) manages them on the Claude API. At a terminal, the `ant` CLI can supply one, provided you are an organization admin. The login below works for nobody else.

**1. Record the active profile.** The admin login makes `admin` the active profile, so first write down which profile has the `*` beside it.

```sh
ant profile list
```

**2. Log in with the `org:admin` scope.**

```sh
ant auth login --profile admin --scope org:admin --base-url https://api.anthropic.com
```

**3. Set the base URL explicitly.** A profile that already exists holds on to the base URL from its first login, so follow the login with this command:

```sh
ant profile set base_url https://api.anthropic.com --profile admin
```

**4. Keep the admin token away from a proxy.** When `ANTHROPIC_BASE_URL` points at a proxy or gateway, the provider can send the admin token to it. Remove the variable for every Terraform command:

```sh
env -u ANTHROPIC_BASE_URL terraform plan
env -u ANTHROPIC_BASE_URL terraform apply
```

**5. Switch back before working on Managed Agents resources.** Agents, environments and vaults need a credential that acts in a single workspace, so reactivate the profile from step 1:

```sh
ant profile activate <profile>
```

If step 1 showed no `*` at all, or showed it on `admin`, activate another workspace login instead. With no workspace login to return to, create one by running `ant auth login --profile default`.